# Design note: system prompt for an autonomous research agent on the Claude Agent SDK

**Context.** The agent reads a small, fixed folder of market reports overnight and writes a summary. It runs on the Python Agent SDK with no person approving its steps.

**Options.** The system prompt is the initial set of instructions that determines how Claude behaves, what it can do and how it responds throughout a conversation. The SDK's `system_prompt` option (`systemPrompt` in TypeScript) allows three starting points: the minimal default, the `claude_code` preset used by the Claude Code CLI, or a custom string.

**Why the preset was rejected.** Two mismatches decided it. The first is the permission model. Claude Code's prompt assumes a human in the loop and a full toolset, while this agent runs autonomously and operates on a narrow set of resources. Either trait marks a different permission model. The second is the task. Most of Claude Code's prompt is guidance about coding, and for research, content or operations agents it competes with the instructions that matter for the job.

**Decision.** The agent gets a custom string. Because the SDK then sends only what we write, the prompt must include any tool guidance and safety instructions that the agent still needs.

**Other controls.** Not every rule has to live in the prompt, and the available mechanisms act in different places:

| Mechanism | Where it acts |
| :- | :- |
| Custom prompt string, or `append` on the preset | Changes the system prompt directly |
| Output style | Changes the instructions Claude Code gives Claude for every response |
| CLAUDE.md | Injected into the conversation as project context |
| Skills, hooks, permissions | Shape behavior outside the system prompt |